**History edits that fail the thinking-block prefix check**

The Claude API's prefix check accepts a thinking block only if the system prompt, tool list and earlier messages before it are unchanged. Three common harness behaviors break that condition in Claude Fable 5.1 conversations:

- injecting per-turn reminders and later removing them
- summarizing older turns in place
- changing the system prompt mid-session

Each has a second cost. Besides failing the check, the edit invalidates the prompt cache from the changed point onward.